**The missing model option for teammates**

Farah leads a mobile team and often has one Claude Code agent coordinate several helper agents. After updating, she scrolls through `/config` twice looking for the row where she used to choose which model the helpers run on. It isn't there.

She is using agent teams, where a leader spawns teammates, and the row was "Default teammate model". Claude Code 2.1.234 (August 17, 2026) removed that setting from `/config`. From that release, agent-team teammates began using the leader's model unless the spawn names one.

That leaves Farah two ways to control the outcome. If every teammate should match the leader, she chooses the leader's model and does nothing more. If one teammate should run on something different, the spawn of that teammate has to name the model.